**Why an MCP client refuses a `file:` or `javascript:` icon**

When a Model Context Protocol (MCP) client meets an image address beginning with `file:`, `javascript:`, `ftp:`, `ws:` or a local app scheme, rejection is mandatory. The same client does not permit a change of scheme or a redirect to a host on another origin. What remains permitted is HTTPS and `data:`, the two URI kinds that revision 2026-07-28 allows consumers to accept in the `src` field of an `Icon`.